It is late, and Samir has just finished revising his forecast spreadsheet after a company's quarterly results. One slide remains for the morning meeting, and he has begun drafting a long recap of the results, his thesis and each edit so that Claude can build it.

He can drop the recap. The conversation carries from Claude for Excel into Claude for PowerPoint. When Samir opens the deck in Claude for PowerPoint after making his edits in Claude for Excel, Claude already knows which cells he changed. He doesn't re-explain the earnings report or the thesis, and a short request is enough:

```
build me the page
```

This needs the Claude for Excel and PowerPoint add-in installed. The order is to sign off on the cells in Excel first and then open the deck, so the page build picks up where he left off.